Rafael administers Windows workstations at a hospital supplier and is about to roll out a new Claude Code version. A predecessor once put Claude Code policies into the Windows registry, while Rafael himself edits `managed-settings.json`. He asks whether the old registry values could cause trouble.

They could. Claude Code 2.1.331 changed start-up on Windows when managed settings are in the registry, and its changelog advises checking them before upgrading. It gives two reasons. An `HKLM` policy outranks `managed-settings.json`, so the registry policy wins over the file Rafael maintains. A broken value can also stop the start.

His order of work follows from that advice: review the managed settings in the registry, including any `HKLM` policy, fix values that are broken, and only then upgrade to 2.1.331.